Jackson annotations take precedence over Swagger annotations in the Claude Java SDK. The SDK accepts both families when deriving a structured outputs JSON schema from Java classes: Jackson Databind annotations such as `@JsonPropertyDescription`, and Swagger Core (OpenAPI 3) annotations such as `@Schema` and `@ArraySchema`. When one of each sets the same schema field, the Jackson value is the one used.